The Workflow tool in Anthropic's orchestration mode example for the Claude API runs subtasks as parallel agents, and its description carries the real behavioral contract for the mode. It contains the opt-in rule, the standing consent (permission to run workflows without asking) that applies while the mode is on, and granularity guidance for sizing the fan-out. It also lists quality patterns the model can use: a verification wave, a completeness critic, and multiphase sequencing.